**Q: I work on a currency desk. A colleague told me the LSEG Connector for Claude has tools for forwards and volatility as well as spot. Is that right?**

Your colleague is right. The Claude marketplace listing for the LSEG (London Stock Exchange Group) Connector includes four foreign exchange (FX) tools whose names begin with `fx_`:

- `fx_spot_price`
- `fx_forward_price`
- `fx_forward_curve`
- `fx_vol_surface`

By name, spot has one tool and forwards have two, one for a price and one for a curve. The fourth, `fx_vol_surface`, is the FX volatility surface tool. These four are among the 20 tools that the listing names for the connector.